**Q: I never set effort in my Claude API requests. I figured every model runs at high unless told otherwise. Is that right for Opus 5.5?**

No. The default effort for Opus 5.5 is medium. Effort controls how thorough the model is, meaning how many tokens it spends on thinking, text and tool calls. There is no universal default to rely on: both the available effort levels and their defaults vary from model to model and from generation to generation. When you switch models, check that model's levels and default instead of carrying over an assumption. To get high effort from Opus 5.5, request it explicitly:

```python
{"output_config": {"effort": "high"}}
```